In a tool-use loop built on raw HTTP, where Claude Messages API replies are handled by shell code instead of an SDK, which part of the JSON should the script inspect after a call? The answer is the field that holds the stop reason, found at the top level of the response object. Its name is `stop_reason`, and `jq` with the `-r` flag returns it without JSON quotes from a reply saved as `$response`:

```bash
echo "$response" | jq -r '.stop_reason'
```